The founder of a recipe-sharing site asks for a short list titled "things we decided to live with". Her developer plans to copy entries by hand from meeting notes.

The Compliance API's Security posture results carry this information. The decision is an attestation with the value Accepted risk, and while in effect it makes the control's `rating` `passed`. A manual control gets `status` `attested_accepted_risk`. An automatic control whose check fails gets `failed_check_accepted_risk`. In both cases the `attestation` object is shown. With the parsed JSON response in `posture`, Python can build the list:

```python
ACCEPTED = {"attested_accepted_risk", "failed_check_accepted_risk"}
living_with = [c for c in posture["controls"] if c["status"] in ACCEPTED]
```

One case will not appear. If an automatic check passes on the very value that was accepted, the control keeps the `status` from its check, and `attestation` is `null`.